The `/workspace` volume marks the boundary of what is lost when you pause an agent on a self-hosted Claude Managed Agents server. Pausing ends the sandboxes of the agent's sessions, idle sessions included. It also ends the sandboxes of coordinators' sessions in which the agent is running a command. Files kept outside a `/workspace` volume don't come back when you unpause the agent, and neither do those sandboxes' processes or logs.